**Streaming tool execution in Claude Code 2.1.154**

Streaming tool execution became always enabled in Claude Code 2.1.154, after previously sitting behind a feature flag. The change covered sessions with telemetry disabled and sessions on Bedrock, Vertex and Foundry. The `←←` shortcut, which opens the agents view, reached the same cases in that release: it started working on Bedrock, Vertex and Foundry and with telemetry disabled.